**My PDF upload to Claude from Ruby went through and I have the returned object. How do I point a message at it?**

Add a `document` content block whose source is the uploaded file. A content block is one item in a message's `content` array. In the Anthropic Ruby SDK, with `file` holding the result of `client.files.upload`, the block is:

```ruby
{ type: "document", source: { type: "file", file_id: file.id } }
```

There are two `type` keys here, and they do different jobs. The outer one, `"document"`, says what kind of content the block holds. The inner one, `"file"`, says that the content comes from the Claude Files API, and `file_id` names which upload. The Files API is out of beta; `client.files` works without a beta header on SDK 1.64.0 or later.